**Why a Tabular Review Grid Has No Blank Cells**

The tabular-review skill, part of the corporate-legal plugin in Anthropic's claude-for-legal repository, builds a table with one row per document and one column per data point. It instructs Claude never to leave a cell empty, on the reasoning that a blank cell hides information. When no positive answer can be produced, Claude must record one of three explicit states instead.

The first state, `not_present`, says that the document was read and the clause is not in it. It is reserved for cases where Claude is confident that the subject matter isn't addressed. The second, `unclear`, says that something is there but cannot be classified with confidence, as happens with ambiguous drafting, a partial clause or conflicting provisions. The third, `needs_review`, says that something was found but a human must make the call. Edge cases, unusual drafting and answers that turn on a judgment the schema doesn't capture all belong there.

The skill keeps the three apart because each tells the reader something different. A deal team handles "the contract is silent on assignment" very differently from "the assignment clause is ambiguous." A single empty cell covering both situations would lose that distinction.

These states occupy a fixed slot in each cell's structure. A cell has four fields: `value`, `state`, `quote` and `location`. The `state` field takes one of `answered | not_present | unclear | needs_review`, and `value` holds the typed answer, or null when the state is not `answered`. The `quote` field carries the verbatim supporting text, with no paraphrase and no ellipsis inside a sentence; any cut must fall at a sentence boundary and be marked. The `location` field records where in the document that quote lives.